**Q: Am I right that the action logs in Common Room's ROI spot check leave out research activity?**

Yes. In path B of the Common Room plugin's roi-attribution skill, the spot check for 10 or fewer named opportunities, `commonroom_list_action_logs` covers workflow sends and segment changes but not research.

Claude tests one contact first and stops if the response is "Contact actions are not enabled". Otherwise it queries by `contactId`, sets `since` to the opportunity's created date minus the lookback, and follows `nextCursor` until `hasMore` is false. The sourced candidate is the earliest `succeeded` log before creation whose action matches `sourced_actions`, the action types agreed with the user. Other workflow steps are ignored. The check takes about 2 calls per contact.